**Four mistaken beliefs about the Anthropic C# SDK**

*"My `Program.cs` has to declare the NuGet package."* A standard console project for the Claude API needs no `#:package Anthropic@*` directive. Running `dotnet new console` and then `dotnet add package Anthropic` produces the `.csproj` and the reference to the SDK. After that, you edit `Program.cs` and use `dotnet run`.

*"Beta features need a separate client class."* `AnthropicClient` serves both kinds of call. With `using Anthropic;` in place, one line creates it:

```csharp
AnthropicClient client = new();
```

Non-beta message requests go through `client.Messages`, and beta requests go through `client.Beta.Messages`.

*"A list call can be streamed straight into `await foreach`."* For `client.Models.List()` the return type is `Task<ModelListPage>`, and that task is not async-enumerable. It has to be awaited before any loop:

```csharp
var page = await client.Models.List();

// this page only
foreach (var m in page.Items) { Console.WriteLine(m); }

// every page
await foreach (var m in page.Paginate()) { Console.WriteLine(m); }
```

The choice between the loops matters. `Items` holds a single page of results, so code that needs the complete list of models uses `Paginate()`.

*"I should confirm every type name before writing code."* Running reflection or inspecting XML docs up front costs more time than it saves. When a type name is unknown, write it in `Program.cs` according to the SDK's naming pattern, compile, and repair it from what the compiler says. A wrong member name, for example, shows up within seconds as `error CS1061: 'X' does not contain a definition for 'Y'`.